# Reviewer's checklist for an earnings-preview draft

Anthropic's anthropics/financial-services repository states that its agents' outputs are staged for human sign-off and that users are responsible for verifying them. This checklist compares a draft with what the repository's `earnings-preview` skill specifies for its output.

**Length and header.** The preview should fit on one page and name the company, the quarter and the earnings date.

**Tables.** Two are expected: one of consensus estimates and one of bull, base and bear scenarios.

**Key metrics.** They should be ranked by importance, and the operational ones should match the sector. For Financials, the skill lists NIM (net interest margin), credit quality, loan growth and fee income. For Healthcare, it lists scripts (prescriptions), patient volumes and pipeline updates.

**Catalyst checklist.** This section should hold the 3-5 things that will determine the stock's reaction. The skill's template reads:

```
1. [Metric] vs. [consensus/whisper number] — why it matters
2. [Guidance item] — what the buy-side expects to hear
3. [Narrative shift] — any strategic changes, M&A, restructuring
```

A whisper number is an expectation drawn from buy-side surveys, as distinct from published consensus.

**Trading setup.** The draft should report recent stock performance and the implied move from options. The skill treats the options-implied move as a statement of what the market expects and says to compare it with the scenarios.

**Calibration.** Past earnings reactions help calibrate expectations, according to the skill, which suggests searching for "[company] earnings reaction history". A reviewer can check whether the stock reactions in the scenario table take that history into account.